**What kinds of billing paperwork should I expect once we're on a Claude Team plan?**

*I handle accounts payable and we just bought a Team plan on the website. I'd like to know what documents will land in my inbox.*

For a Claude Team plan purchased directly on the web, your organization can receive four types of billing documents. Subscription invoices cover your seats at the start of each billing cycle. Seat change invoices arrive when an owner adds members or upgrades seats partway through a cycle. Usage credit receipts appear if your organization has enabled usage credits, with one receipt per purchase. Credit notes are issued when Anthropic refunds part of an invoice after it went out, and each one references the original invoice.